`api_key_id` is `null` in Claude's Usage and Cost Analytics API (beta) whenever a request carried no API key. Examples are requests from the Claude Console, requests authenticated by a Workload Identity Federation token, and Claude Code usage after a sign-in without an API key. A missing key doesn't remove attribution for federation tokens: the `actor` dimension, which records who a request is attributed to, shows the service account that the token acts as.